`agent.tool_execution` spans in Claude for M365 OpenTelemetry data do not cover every tool call. In PowerPoint (`delegate_slides`, Claude account sign-in), a slide worker's call that the add-in drops without running has none. That happens when the reply is cut off at its length limit, arrives after the worker's last look at its slide, after Stop, or after the worker's time limit, or also holds a tool that the model provider runs. A worker's web search, web fetch, tool search or code execution has none either, and the worker is stopped when that reply arrives. The same gap applies to a web search by the check behind Word's `explain_edits` tool.